# Briefing: Contact Center, Virtual Agent and Phone Use Cases in the Zoom Plugin

**Subject.** The partner-built Zoom plugin for Claude, in Anthropic's knowledge-work-plugins GitHub repository, includes a cross-product skill named `zoom-general`. Four of the use cases it lists concern Zoom Contact Center, Zoom Virtual Agent and Zoom Phone, and each is matched to a set of plugin skills.

**Contact Center apps.** The use case Contact Center App Lifecycle and Context Switching covers apps that handle engagement events and multi-engagement state. It needs `contact-center` and `zoom-apps-sdk`.

**One bot flow on several surfaces.** The Virtual Agent Campaign Web and Mobile Wrapper delivers a single campaign-driven bot flow across the web and native mobile wrappers. Its skills are `virtual-agent` and `contact-center`.

**Feeding the bot's knowledge.** The Virtual Agent Knowledge Base Sync Pipeline brings external knowledge content into Zoom Virtual Agent. It offers two methods, web sync and custom API connectors, and it calls for three skills: `virtual-agent`, `zoom-rest-api` and `zoom-oauth`.

**Calls in a CRM.** The Zoom Phone Smart Embed CRM Integration builds CRM dialer and call logging flows from Smart Embed together with the Phone APIs. It requires `phone`, `zoom-oauth` and `zoom-webhooks`.

**Overlaps.** The `contact-center` skill appears in both the lifecycle case and the campaign case, and `virtual-agent` appears in both the campaign case and the knowledge sync case. A team that delivers a campaign bot and also syncs its knowledge base would therefore draw on four skills: `virtual-agent`, `contact-center`, `zoom-rest-api` and `zoom-oauth`. The phone integration is the only one of the four use cases that lists `zoom-webhooks`.